**A hold and its two conditions (Claude Messages API, async tools)**

A hold is the period in which an application leaves a call to the `wait` tool (type `wait_20261101`) without an answer. Two conditions must be true together: the response contains no tool call except `wait`, and an async call, meaning one that got a running result and has no final result yet, is still in progress. With nothing running, the wait call is answered at once. With another tool called beside `wait`, all the calls are answered at once, because holding would delay the first result of that other tool.